Glossaries, terms and categories form one group of catalog objects that a Claude Code user can manage with natural language, under the heading of glossary management. Domains and data products form a second group, under the heading of data mesh operations. A request like "Create a glossary term called 'Monthly Active Users' with a definition" falls in the first group. The plugin that supports both is Atlan, which connects Claude Code to an Atlan data catalog.